**Q: I assume that once Claude finds me a Getty image I like, I still have to go to gettyimages.com to license it and fetch the file. Correct?**

That trip isn't needed. The Claude marketplace listing for the Getty Images MCP server describes licensing and downloading as one step. You authenticate with your Getty Images account, then download a fully licensed file straight into your workflow, and the listing states that no separate visit to gettyimages.com is necessary. One condition applies: you must already hold a Premium Access subscription or Editorial Subscription permission. Questions about that requirement go to your Getty Images representative.